Keiko, a front-end developer, is building a timeline view that lists Claude artifact versions by date with a label for each row. During testing, one row crashes the page because its label is missing.

Both values come from the Claude API compliance endpoint `GET /v1/compliance/apps/artifacts/{artifact_version_id}`. The `created_at` field is a string in date-time format, such as `2019-12-27T18:11:19.117Z`, and it records when the artifact version was created. That makes it the field to sort her timeline on. The `title` field is the artifact title, declared as a string or null, which explains the crash.

Keiko parses `created_at` as a date-time and adds a fallback label of her own for rows where `title` is null.